One of Elena's test cases for her documentation-writing plugin in Claude Code scored below passing. The summary gives her a single note, and she wants to see which run failed, on which check, and why a second model disliked the reply.

The report from `claude plugin eval` (Claude Code v2.1.269 or later) has that detail. For every run it shows each grader's verdict and explanation, a grader being a pass/fail check on what Claude produced. For `llm` graders it also shows the judge's votes and the excerpt the judge evaluated, so Elena can read the text behind the decision.

She opens the `Published:` URL printed after the summary table. That line appears only when the account can publish reports; otherwise she opens the `report.html` path on the `Report:` line.